**Q: If I skip `max_content_bytes` when creating a telemetry destination with Anthropic's Terraform provider, spans are still capped by some API limit, right?**

A: Right. On `anthropic_beta_telemetry_destination`, `traces.max_content_bytes` is the most bytes of content that one exported span can contain. Leaving it out on create is the same as `null`, which sets no bound of your own, so only the API's maximum applies.

When you do set it, the value can run from 1 up to the API's maximum. If you choose a number above that maximum, the resulting error states what the maximum is.